`POST /v1/sessions`, which creates a Claude Managed Agents session, began accepting `initial_events` on July 22, 2026. The list can hold up to 50 events, and the allowed types are `user.message` and `user.define_outcome`. When the list is non-empty, the agent loop starts within the creation call itself. A separate send-events request is then unnecessary for starting work.